**Q: Hi! First time administering this. Our engineering group needs a few Claude Desktop settings that the rest of the company shouldn't get. We manage Claude Desktop on 3P from the Enterprise Admin Console. How do I give just that one group different values?**

Use a permission policy. In the Enterprise Admin Console, a permission policy sets the settings of Claude Desktop on third-party (3P) that differ for one group of users, such as your engineering group. The organization's configuration itself is edited in the **Desktop 3P** section of **Organization settings** on claude.ai, and the permission policy holds the differences for the group. When users sign in with their work accounts, the app downloads the settings that apply to each of them.